Noise filtering is a Semgrep feature that analyzes security alerts to separate true issues from false positives. It is one of several Semgrep features powered by a variety of large language models, including Claude. Anthropic's case study says noise filtering reduces alert volume by 20% out of the box and by up to 40% over time. To measure its accuracy precisely, Semgrep built evaluation suites containing thousands of pre-classified security findings, according to Staff Engineer Bence Nagy.